**Q: I've always read a vendor's use restrictions by skimming the list of banned activities. If our use isn't named there, we're fine under claude-for-legal's vendor-ai-review approach too, right?**

Not necessarily. The vendor-ai-review skill in the ai-governance-legal plugin of Anthropic's claude-for-legal repository starts with what the customer is prohibited from doing, but it goes further. It compares those restrictions with what the customer actually wants to use the tool for. It also watches for definitional terms that could sweep in the intended uses, and its example is "automated decision-making". A use that is never listed by name could still fall inside a term like that, so the review reads the contract's definitions alongside the prohibitions.